**How long is a workflow run allowed to go in Claude Managed Agents? I'd like to show users a countdown to the deadline.**

The default lifetime is 24 hours, but the agent can set a different one. A workflow run (one execution of the multi-agent program the agent wrote, under the dynamic workflows beta) ends with `timeout_error` when it reaches its lifetime.

An accurate countdown can't be built from events alone, because no event says what lifetime the agent set. A timer that assumes 24 hours will be wrong whenever the agent chose another value. Time spent paused also counts: the lifetime keeps passing while a run is paused, whether by the budget or after an interrupt. Watch for `workflow_run.status_ended` to learn when the run actually ends.